Kenji, a graduate student, runs throwaway experiments with Claude from a Python script and is tired of approval questions slowing each run. He wants one switch that removes them, and he has written a comment in his script saying the switch "turns off every check".

The switch he is looking for in the Python Agent SDK is the permission mode `"bypassPermissions"`, one of the `PermissionMode` values that control tool execution. His comment overstates what it does. The mode bypasses most permission checks, and some controls still apply while it is active, so his script can't assume that every tool call passes unchecked. The mode should also be used with caution, because most of the checks that normally stand before a tool call are skipped.

```python
from claude_agent_sdk import ClaudeAgentOptions

# Bypasses most permission checks, not all. Use with caution.
options = ClaudeAgentOptions(permission_mode="bypassPermissions")
```